Sending some Claude API requests with `"us"` and others with `"global"` gives an organization no extra rate limit capacity, because both kinds consume one pool:

```text
inference_geo: "global"
inference_geo: "us"
```

The sharing extends to every value of this parameter, which C# and Go write as `InferenceGeo`, Java and PHP write as `inferenceGeo`, and the API calls `inference_geo`.